# Reading per-project chat activity with the Claude API

An organization on a Claude Enterprise plan can measure how its chat projects are used through Get Chat Project Usage, a beta analytics endpoint of the Claude API. The call is `GET /v1/organizations/analytics/apps/chat/projects`, and the API key must carry the `read:analytics` scope. The response has activity metrics for each project in the organization, ordered by project ID.

To report on one day, set `date` to a UTC date in YYYY-MM-DD format. The earliest accepted day is 2026-01-01. A request that covers a range uses `starting_date` instead, and the two parameters are not used together.

```bash
curl "https://api.anthropic.com/v1/organizations/analytics/apps/chat/projects?date=2026-03-10&limit=500" \
    -H 'anthropic-version: 2026-10-21' \
    -H "Authorization: Bearer $ANTHROPIC_API_KEY"
```

The response holds a `data` array of `BetaAnalyticsProjectActivity` rows. Every row identifies its project by `project_id`, a tagged identifier of the form `claude_proj_...`, and by `project_name`. Three fields measure activity: `message_count` is the number of messages sent in the project on the requested day, `distinct_user_count` counts the people who used it, and `distinct_conversation_count` counts its conversations. Two more fields, `created_at` and `created_by`, record when the project was made and by whom.

Results arrive in pages linked by a cursor, an opaque string that marks where the next page begins. `limit` sets the page size from 1 to 1000 and defaults to 100. When more rows remain, the response's `next_page` field holds the cursor, which the next request sends as `page`. A null `next_page` means that the last page has been read.